Session transcripts in Claude Managed Agents (beta) persist until the developer deletes them. The reason lies in what a session is: a stateful resource, which runs an agent in its own sandbox. This persistence appears alongside the feature's status for zero data retention (ZDR), which is "Not eligible". One exception to that status exists, for self-hosted Managed Agents under Legacy ZDR.